A team building an observability panel for a coding agent wants to label what Claude was producing when each reply was cut short. They need the set of labels, and they have noticed that some entries show nothing at all.

Their agent uses Resumable Messages, a Claude API beta (header `resumption-2026-10-08`) whose paused responses describe the unfinished block in `incomplete_content`. An item there has one of six types: `incomplete_text`, `incomplete_thinking`, `incomplete_connector_text`, `incomplete_tool_use`, `incomplete_server_tool_use` or `incomplete_mcp_tool_use`. More types can be added, so the panel needs a fallback label for unknown values.

The blank entries have an explanation too. No incomplete type exists for a `redacted_thinking` block, so a stop inside one leaves `incomplete_content` empty. A stop between blocks does the same.